A Claude Code subagent, which is an isolated Claude instance with its own context window, gives cleaner and more objective code review, according to Anthropic's guide, because it doesn't inherit the assumptions, context or blind spots of the primary conversation. The `/clear` command also resets context and conversation history for a similarly unbiased slate, but that history is lost entirely. With a subagent, the main conversation stays intact.